The permission value `ask`, which appears in the `EvaluatedPermission` field of a Claude Managed Agents stream event, means that a tool call is paused until the client allows or denies it. The Anthropic Go SDK (beta namespace) spells it `anthropic.BetaManagedAgentsAgentEvaluatedPermissionAsk`. It is broader than `always_ask`: a call under `auto` that received no determination carries the same value, so one comparison catches both cases.

```go
current := stream.Current()
if current.EvaluatedPermission == anthropic.BetaManagedAgentsAgentEvaluatedPermissionAsk {
    // reached for always_ask, and for auto with no determination
}
```